Inline comments on a pull request that point out security concerns and recommend fixes are the output of an automated review. Opening a new pull request is what sets the review off, and the code changes are what it examines for vulnerabilities. This behavior comes from the GitHub action for Claude Code's automated security reviews, and it applies only after that action is installed and configured.